The StoreConnect Agent Skills listing in the Claude marketplace shows six skills, three commands and five agents. The skills are `storeconnect-apex-integration`, `storeconnect-components`, `storeconnect-controllers`, `storeconnect-debug-performance`, `storeconnect-forms` and `storeconnect-liquid`. For commands, it shows `/sc-auth`, `/sc-publish` and `/sc-theme-review`. The agents are `sc-pos-developer`, `sc-salesforce-manager`, `sc-store-designer`, `sc-theme-developer` and `sc-theme-reviewer`. All of them serve work on StoreConnect storefronts or point of sale (POS).